**Q: I'm new to triggering Claude Code routines by API, and I can't tell 401, 403 and 404 apart. Which one means what?**

On the experimental endpoint that starts a routine run, `POST /v1/claude_code/routines/{routine_id}/fire`, each status points to a different problem:

- **401 `authentication_error`**: the `Authorization` header has no bearer token, or the token does not match the routine you are firing. Each token (prefixed `sk-ant-oat01-`) belongs to one routine.
- **403 `permission_error`**: the account or organization does not have access to this endpoint. Calling it requires a claude.ai Pro, Max, Ultra, Team, or Enterprise plan with Claude Code on the web enabled.
- **404 `not_found_error`**: the routine does not exist. Check the ID in your URL, which starts with `trig_` rather than `routine_`.

A routine here is a saved configuration of prompt, repositories and connectors.